A hundred or more tests a day, against a hundred a year under traditional A/B testing, is how one executive measured the speed-up in iteration at Cox Communications after its work with Claude and Accenture. He attributed the change to being able to make changes much quicker and with less risk. The comparison came from Matthew Shorts, head of Cox's infrastructure organization, in a case study Anthropic published on June 29, 2026.